After several close-ups of a detailed chart, a data journalist's script starts failing because its Claude API requests have grown too large. He returns each magnified crop as PNG.

Tool results accumulate in the conversation, and a few full-budget PNG crops (crops enlarged to the model's image limits) of a detailed chart can exceed the Claude API's 32 MB request size limit. For this reason the Claude Cookbook zoom tool returns zoomed crops as JPEG rather than PNG. In Python with Pillow, for an RGB image:

```python
from io import BytesIO

buffer = BytesIO()
image.save(buffer, format="JPEG", quality=92, subsampling=0)
```

`subsampling=0` keeps full chroma resolution; 4:2:0 subsampling halves color detail and can smear 1–2 pixel colored lines. Transparent images should first be composited onto white, because a bare `.convert("RGB")` turns transparent backgrounds black. For conversations with many large images, the Files API keeps request payloads small.